**Adding and searching Grafana annotations**

A global annotation in Grafana, one not tied to a dashboard, is made by omitting the dashboard from the create request. The full body can hold `time` in milliseconds, an optional `timeEnd`, `tags`, `text`, `dashboardUID` and `panelId`, sent with `POST /api/annotations`. Searching returns up to 100 results by default through `limit` and offers no `page` parameter. Repeated `tags` are ANDed, `from`/`to` are millisecond epoch, `type` is `annotation` or `alert`, and `dashboardUID` and `panelId` are accepted too. The grafana-api skill of Anthropic's `grafana` plugin documents this search as `GET /api/annotations`.